Two settings, `mcp.allowed_hostnames` and `mcp.private_hostnames`, govern which MCP servers a self-hosted Claude Managed Agents server may contact. The first is the allowlist of exact hostnames. It has no default, and while it is unset the server connects to no MCP server at all. The second picks out the names on that allowlist that are permitted to resolve to a private address. Its entries must come from the allowlist, and it can be set only in the YAML settings file because it has no environment variable.